**Decision guide: branching on the result of a Claude Tag workspace update**

A program that calls Update Slack Workspace in the Claude API (beta), `POST /v1/organizations/claude_tag/slack_workspaces/{id}`, can sort each response with three questions.

**Is the status 200?** Then the body is a `BetaClaudeTagSlackWorkspace` object describing the connected Slack workspace, and the program can read its `settings`.

**Does the body carry one of the endpoint's own error codes?** Look at `error.details.error_code` and match it against this table.

| `error.details.error_code` | HTTP status |
|---|---|
| `api_key_scope_missing` | 403 |
| `claude_tag_writes_not_enabled` | 403 |
| `compliance_configuration_restricted` | 403 |
| `organization_level_scoped_api_key_required` | 403 |
| `environment_not_found` | 404 |
| `slack_channel_set_up_environment_not_found` | 404 |
| `slack_channel_set_up_settings_conflict` | 409 |

Branch on the code when the distinction matters. Four codes arrive as 403 and two as 404, so a handler keyed only on status cannot tell `environment_not_found` from `slack_channel_set_up_environment_not_found`. Among the seven, only the 409 status maps to a single code.

**Is it some other failure?** Keep a fallback branch. The general HTTP errors of the Claude API can come back from any method, including this one.

One more decision concerns cleanup. When a value is refused, the program has no partial write from that request to undo, because the endpoint stores no setting from a request containing a refused value. The whole set of intended changes should be treated as still pending.